**Q: I want to leave right now and see how the different Uber rides stack up against each other. The Uber plugin for Claude handles that kind of comparison, correct?**

Correct. The Uber plugin for Claude lets you check up-to-the-minute fare estimates for on-demand trips, meaning immediate ones, which matches a plan to leave now. You can compare ride options across Uber products, and you can view the ETA (estimated time of arrival), pricing ranges and key product features. Keep the condition in mind: the plugin's marketplace listing describes these fare estimates as being for on-demand (immediate) trips. The figures are estimates, and the listing refers to pricing ranges among the things you can view.